The `max_characters` parameter controls truncation when Claude views large files with the text editor tool. It sits in the tool definition next to `type` and `name`, and a Messages API request may omit it. Compatibility is limited: only `text_editor_20250728` and later versions of the tool work with `max_characters`.

```json
{
  "type": "text_editor_20250728",
  "name": "str_replace_based_edit_tool",
  "max_characters": 10000
}
```

This definition sets the truncation length for viewed file contents to 10000 characters.